An indie game developer connected his code repository to an agent on Claude and supplied credentials along with it. Later he reads the configuration back to check his work and notices that the credentials are missing. He worries that he set something up wrong.

The missing value is expected behavior. In Managed Agents, as described in the Claude API's beta Deployments API, a configured session resource has the type `BetaManagedAgentsSessionResourceConfig`. It echoes the input minus write-only credentials, so credentials that can only be written do not come back. The resource can be a GitHub repository, a file or a memory store:

```
BetaManagedAgentsGitHubRepositoryResourceConfig
BetaManagedAgentsFileResourceConfig
BetaManagedAgentsMemoryStoreResourceConfig
```

The developer can compare the rest of the echoed configuration with what he sent.